**Getting alerted when Claude Code is stuck on an approval**

Suppose you switched windows and Claude Code is now waiting for you to approve a tool call, or to allow a network request from a sandboxed command. To hear about it, add a `Notification` hook (a user-defined shell command) and narrow it with the matcher `permission_prompt`. The alert comes after the prompt has sat for roughly six seconds. That timing isn't identical everywhere: a terminal is timed differently from hosts that handle permission requests via the Agent SDK, including Claude Desktop and the VS Code extension. Alerts for sandbox network requests in a terminal begin with v2.1.246.